Which part of an agent's multiagent setup needs its own model before it can be enabled? In the Claude Managed Agents beta, only one of the three members of the `multiagent` object (type `multiagent_20261001`) has that requirement, and it is also the only one that starts out disabled. That member is `advisor`. A developer who never mentions it gets no advisor, whereas leaving out `workflows` or `subagents` still gives the agent both, since those two default to enabled. Enabling the advisor means supplying `model` along with `{type: "enabled"}`.